**Questions and answers on the scope of Anthropic's Enterprise AI Transformation Guide for Life Sciences**

*Who is using AI in life sciences, according to the guide?*
Anthropic says that life sciences organizations are giving frontier AI to two groups, their scientists and their regulatory teams. The benefit it reports is speed: early movers are seeing real gains in how quickly they can work.

*Does the guide acknowledge obstacles?*
It does. Among the reasons it gives for companies feeling less ready for AI than eager for it are fragmented data and scientific doubt. Data is split across discovery, development, and regulatory functions, and scientists, in the guide's words, "rightly question whether AI can meet the rigor their work requires."

*Which business areas does it examine for use cases?*
There are four: R&D, clinical development, regulatory affairs, and commercial functions. The guide starts by identifying high-impact AI use cases across them.

*What does it say a business case should accomplish?*
After use cases, the guide walks through how to build business cases that do two things together. They win cross-functional support, and they meet compliance requirements.

*Which organizations does it feature?*
Teams at Bluenote, Biomni, FutureHouse, and Novo Nordisk appear in the guide. Anthropic shares how those teams put AI to work to drive better scientific and regulatory outcomes.